**Help wanted:** I tried to remember whether `ant` wants `key=value` or something like a `--key` flag when editing a profile. What's the right form for the Claude API's CLI?

**Answer:** Neither. The key and the value are two plain arguments after `set`, and `--profile` names the profile to edit: `ant profile set <key> <value> --profile <name>`. Here is a concrete case that records a workspace ID on a profile called `other-ws`:

```bash
ant profile set workspace_id wrkspc_01... --profile other-ws
```

This particular key comes with a caveat. The edit changes the profile config, while credentials that were issued earlier are unaffected. Run `ant auth login` under `other-ws` to mint a token for the workspace you just recorded.